**Q: Two things are tripping me up with Jira's rich-text JSON. How do I tag a teammate in it, and how do I turn what comes back into something a person can read?**

That JSON is Atlassian Document Format (ADF), the tree that Jira Cloud's v3 API uses for descriptions and comment bodies. To mention a user, add a `mention` node whose `id` attribute is the person's `accountId`, the identifier that Jira Cloud uses for users:

```json
{"type":"mention","attrs":{"id":"<accountId>"}}
```

For reading, the jira-api skill in Anthropic's claude-tag-plugins repository gives two options. Request `expand=renderedFields` and Jira returns HTML. Alternatively, walk the ADF tree yourself and concatenate the `text` nodes.